Sunita administers a third-party (3P) deployment of Claude Desktop for an engineering firm. She had written permission rules for external tools, yet tools from a plugin's locally running server were not covered, and neither was a tool with a dot in its name.

Claude Desktop v2.110.0 (2026-09-15) widened what those rules reach in 3P deployments. MCP (Model Context Protocol) servers supply tools to Claude, and tool permission entries in `managedMcpServers` and `orgPluginSettings` were changed to apply to MCP servers from any installed plugin, including ones that run locally. Permission rules also began applying to tools whose names contain characters such as dots or spaces. Sunita keeps writing her rules in those two keys. After updating, she should review existing entries, since they now apply to plugin servers and tool names that they previously missed.